**Q: My Claude Agent SDK script already ignores error results inside the message loop, but it still crashed with an exception when the agent couldn't match my schema. What did I miss?**

A single-shot `query()` does two things on failure. It first yields the error result, for example one with the subtype `error_max_structured_output_retries`, which means no valid output remained after multiple attempts. After that it throws in TypeScript or raises in Python. A condition inside the loop handles the message but not the exception, so wrap the whole loop in `try`/`catch` (TypeScript) or `try`/`except` (Python). With `schema` as your JSON Schema:

```typescript
try {
  for await (const message of query({
    prompt: "Find all TODO comments in this codebase and identify who added them",
    options: { outputFormat: { type: "json_schema", schema: schema } }
  })) {
    // read message.structured_output from a successful result
  }
} catch (error) {
  console.error(`Session ended with an error: ${error}`);
}
```

In Python, put `except Exception as error:` around the `async for` loop.